**`input_transformations` and its companions stop at the request**

`input_transformations`, the `anthropic-thinking-prefix-mismatch` header and the 400 error text are the Claude API's three reports on preserved-thinking failures, which occur when history changes before a replayed thinking block on models such as Claude Fable 5.1. None identifies the line of application code responsible. The header's `pattern` and `changed_validated` fields indicate where in the request to look, if this unpublished header is present. A diff of two consecutive requests shows what changed there, and a scan of the code shows what wrote it.